**Q: I wrote a `getForecast` function for my Go MCP server and figured that defining it was enough to expose it as a tool. Is there another step?**

Yes, the handler has to be registered on the server. In the Model Context Protocol (MCP) Go SDK you do that with `mcp.AddTool`, which takes the server, an `mcp.Tool` carrying the tool's name and description, and the handler function:

```go
mcp.AddTool(server, &mcp.Tool{
	Name:        "get_forecast",
	Description: "Get weather forecast for a location",
}, getForecast)
```

Here `server` is the value returned by `mcp.NewServer`. The tool's name, `get_forecast`, comes from the `Name` field and differs from the Go function name `getForecast`. The MCP tutorial's weather server calls `mcp.AddTool` a second time to register `get_alerts`, with the description "Get weather alerts for a US state" and the handler `getAlerts`.